**Looking up Claude Code's configuration directory and login end date**

Which configuration directory is the Claude Code CLI using, and how long can a stored login be expected to last at most? The JSON from one command answers both questions:

```bash
claude auth status
```

The directory shows up under `configDirectory`, on Claude Code v2.1.268 or later. The stored login's latest expected end date shows up under `loginExpiresAt`, starting with v2.1.318, and code that reads it should allow for a value of `null`.